`workspace:inference`, set as the `oauth_scope` of a Workload Identity Federation rule, limits the minted token to the Claude API's inference endpoints in the rule's workspace. These are Messages (including streaming and token counting), Models, and the OpenAI-compatible chat endpoint. It suits workloads that only need to call Claude and never need to manage Files, Skills, or other resources.